**Recovering a conversation after its tool list was edited**

A deployment rewords a tool description, and a running Claude Opus 5.6 conversation starts returning 400 errors on the Claude API. Its thinking blocks now fail the prefix check, which requires `system`, `tools`, and earlier messages to stay as they were. The conversation can continue if the API removes the invalid blocks. Those blocks go unbilled, although removing them can raise costs. On that conversation's later requests, send the beta header `thinking-binding-controls-2026-08-01` with `thinking.block_binding.prefix_mismatch_behavior` set to `"drop_block"`. Don't apply it to all conversations to hide errors.